**Public** visibility is the sharing option for Claude Code cloud and Remote Control sessions on Max, Ultra and Pro plans. Those plans offer two settings, **Private** and **Public**. When a session is shared as **Public**, anyone who has the link and is signed in to claude.ai may be able to open it.